`seo-tools` is the skill in the Windsor.ai for Organic Traffic plugin for Claude that reads SEO (search engine optimization) tool and webmaster data through Windsor.ai. From Semrush, Ahrefs, SE Ranking and Serpstat it reads rankings, keywords, backlinks and competitors. It also reads search performance from Bing Webmaster Tools, as well as data from PageSpeed Insights.